**Q: I'm new to tool-result clearing on the Claude API. I see `keep` and `clear_at_least` in examples. Are both of those token counts?**

Only one of them is. On the `clear_tool_uses_20250919` edit, which drops old tool results from the context window, `keep` is a count of tool uses and `clear_at_least` is an amount of input tokens. The inner `"type"` field names the unit in each case. In Python:

```python
{
    "type": "clear_tool_uses_20250919",
    "trigger": {"type": "input_tokens", "value": 200_000},
    "keep": {"type": "tool_uses", "value": 6},
    "clear_at_least": {"type": "input_tokens", "value": 30_000},
}
```

Here the 6 means six tool uses and the 30,000 means 30,000 input tokens. The edit goes in the `"edits"` array of `context_management`. These numbers come from a Claude Cookbook demo (March 20, 2026) that ran with `betas=["context-management-2025-06-27", "compact-2026-01-12"]`, and they were tuned for visibility, not production.